**Q: I set `CLAUDE_STREAM_IDLE_TIMEOUT_MS=60000` so Claude Code would drop dead streams after a minute, but it doesn't seem to apply and I got no error. What's going on?**

Your value was clamped. `CLAUDE_STREAM_IDLE_TIMEOUT_MS` is the number of milliseconds before Claude Code's event-level and byte-level streaming idle watchdogs close a stalled connection. When you set it explicitly, the lowest accepted value is `300000`, or 5 minutes. Anything smaller is silently raised to that minimum, so that extended thinking pauses and proxy buffering are absorbed.

There is an upper limit too, but for the byte-level watchdog: it caps the value at 30 minutes. Also check whether `CLAUDE_BYTE_STREAM_IDLE_TIMEOUT_MS` is set in your environment, because that variable takes precedence over `CLAUDE_STREAM_IDLE_TIMEOUT_MS` for the byte-level watchdog.